**Questions from a new member of a Claude Team plan**

**Do I have to upload files every time I want Claude to know about our work?**
Not for material held in supported workplace tools. The Team plan includes connectors for Slack, Microsoft 365, GitHub, Google Drive, Gmail and Google Calendar. With these connected, Claude searches and retrieves context from your existing documents, emails, calendars and team communications without manual uploads.

**How does my organization manage my access?**
It uses the plan's admin tools, which handle access and billing centrally and are included even with Standard seats. Identity features include Single Sign-On (SSO), Domain Capture and Just-in-Time (JIT) provisioning. Role-based permissioning lets the organization set access levels and control user privileges.

**I first used Claude on a Wednesday. Will my weekly limit reset on Wednesdays?**
Your start date doesn't determine it. Your account is assigned a fixed reset day and time, which remains the same whenever you begin using Claude and whenever the subscription started. This holds for Standard and Premium seats alike.

**Where do I find that time, and how much do I get back?**
Settings > Usage shows your next reset. You receive the full weekly allowance in each cycle.

**Is there a way to refill my limits before the scheduled time?**
Yes, if you have a limit reset. Using it brings your five-hour session limit or your weekly usage limits back to full.